A client that tracks workflow runs (executions of agent-written programs that run many agents) in the Claude Managed Agents beta needs a fallback for endings it has never seen, and the fallback differs by level. An unknown value at the outer level, `result.type`, means that the run is over and ended in some other way. An unknown value one level down, in `error.type`, still counts as an error. Both fields appear when a run fails, as in `{"type": "error", "error": {"type": "timeout_error", "message": "..."}}`. You can write the inner `message` to your logs safely. All of this arrives in `result` on the run's `workflow_run.status_ended` event.